A law clinic student's case memo needs a view of the whole matter once each legal issue has its own Issue, Rule, Application and Conclusion (IRAC) block: what looks good for the client, what looks bad, and what is still unknown. In Anthropic's claude-for-legal repository on GitHub, the legal-clinic plugin assigns that job to Step 3 of its memo skill, run as `/legal-clinic:memo`. Claude is told to keep strengths, weaknesses and open questions apart from the IRAC blocks and to put them afterward.